Priya maintains a payments library and lives in her terminal. She already signs in to GitHub with the `gh` command-line tool and wants Claude to work on her repositories on remote machines, but she would rather not click through a browser authorization flow.

Claude Code cloud sessions, which run Claude Code on cloud infrastructure, can take their GitHub connection from the GitHub CLI. With the Claude Code CLI installed, which is required, she runs this inside it:

```text
/web-setup
```

Her company is on a Team plan, and that adds a condition. On Team and Enterprise plans the command becomes available only after an Owner of the Claude organization turns on Quick setup. If nobody has enabled it, Priya needs to ask an Owner first. Organizations with Zero Data Retention enabled or the HIPAA configuration applied can't use `/web-setup` at all.